A screenwriting tool passes its model costs on to studios scene by scene. One scene began streaming from Claude Fable 5.2, was declined partway, and was then handled by Claude Opus 4.8. The tool's cost calculator charged only for the second model, at Claude Fable 5.2 prices.

The calculator is wrong on both counts. The handoff comes from refusal fallbacks on the Claude API, the beta `fallbacks` parameter (here `[{"model": "claude-opus-4-8"}]` with `anthropic-beta: server-side-fallback-2026-07-01`) that re-runs a declined request on another model inside the same call. A decline that happens mid-stream is billed at normal rates, so the interrupted Claude Fable 5.2 attempt is a real cost. The rescue run bills at the fallback model's own rates, which for this scene means Claude Opus 4.8 pricing. A decline before any output is a separate case that this rule doesn't cover.